Three hundred seconds is how long a Claude Tag-signed JSON Web Token (JWT) remains valid unless you set the integer `jwt_lifetime_seconds`. On an `oauth2_jwt_bearer` credential in the beta Claude Tag API (Claude Enterprise organizations only), the token's `iss` comes from the required `issuer` and its `aud` from the required `audience`. A `sub` claim comes from optional `subject`, and a `scope` claim from optional `scope`. Check how the service handles that last claim: it appears nowhere else, so if it goes unread, the access token's permissions can exceed or fall short of the request.